A platform administrator named Tobias hears that a colleague's new agent needs a "server" for its one custom function. He starts reserving a port and planning a second process to supervise.

None of that is required. The Claude Agent SDK for Python bundles custom tools with `create_sdk_mcp_server`, and the result is an in-process MCP server. Despite the name, there is no subprocess and no network transport. The server object is the unit passed to the agent:

```python
from claude_agent_sdk import ClaudeAgentOptions, create_sdk_mcp_server, tool

@tool("check_policy", "Look up the expense policy for a category.",
      {"category": str, "amount": float})
async def check_policy_claude(args):
    return {"content": [{"type": "text", "text": "limit: 75.0"}]}

policy_server = create_sdk_mcp_server(name="expense", tools=[check_policy_claude])

options = ClaudeAgentOptions(
    mcp_servers={"expense": policy_server},
    allowed_tools=["mcp__expense__check_policy"],
)
```

`ClaudeAgentOptions` is the agent's configuration, and its `mcp_servers` field receives the bundle. Tobias deploys one Python process.